**`settings` came back `null` for an RBAC Group**

*Got `"settings": null` when fetching a group's Claude Code managed settings. Does that just mean the settings are empty?*

No. In the `BetaClaudeCodeRBACGroupManagedSettings` object returned by the Claude API's Get RBAC Group Claude Code Managed Settings endpoint (`GET /v1/organizations/claude_code/managed_settings/rbac_groups/{rbac_group_id}`), `settings` normally holds the RBAC Group's settings document as a map, like this:

```json
"settings": {
  "foo": "bar"
}
```

A `null` there means the document can no longer be read. The fix is to replace the group's settings document. Code that consumes this field should accept both cases, a map or `null`. The endpoint belongs to the Claude Code Managed Settings API, which is in beta and available to Claude Enterprise organizations only.